# No database tools on the host, and a backup is due

A community radio station generates show notes with self-hosted Claude Managed Agents on a single Docker host. Its developer needs a database copy before upgrading and is about to look up a Postgres client, user name and database name to type in by hand.

On Docker Compose, `pg_dump` runs inside the `postgres` service. From the old Compose directory, with the database still running, enter:

```bash
set -o pipefail
docker compose exec -T postgres sh -c 'pg_dump -U "$POSTGRES_USER" -d "$POSTGRES_DB" -Fc' \
 | age -r "$(cat cma-backup.agepub)" -o cma_server-<old-version>.dump.age
```

The only edit is `<old-version>`, which becomes the old release's number. Leave `$POSTGRES_USER` and `$POSTGRES_DB` exactly as they appear. The `age` tool (1.4.0 or later) encrypts the dump with the public key `cma-backup.agepub`, kept in the current directory. Choose an unused output name, because `age` overwrites existing files.